**Q: My worker was halfway through a tool call when someone paused the agent. Can it still submit the result, or is everything rejected now?**

It can submit it. A self-hosted Claude Managed Agents server keeps accepting tool results for a paused agent, with one exception: a request that carries an interrupt along with the tool result is not accepted.

The requests that a pause blocks are new sessions, messages and tool confirmations. Each of those comes back as HTTP `400` with `error.details.error_code` equal to `agent_paused`. Notice that tool results and tool confirmations land on opposite sides: the result goes through, while the confirmation is refused for as long as the agent stays paused. Handle the two separately in your client code.